**I've built price/volume bridges for years, but leadership now wants mix shown on its own line. Does the variance-analysis skill in Anthropic's finance plugin have formulas for that?**

It does. Alongside its basic price/volume method, the skill gives a three-way decomposition that separates mix into its own effect:

```
Volume Effect = (Actual Volume - Budget Volume) x Budget Price x Budget Mix
Price Effect  = (Actual Price - Budget Price) x Budget Volume x Actual Mix
Mix Effect    = Budget Price x Budget Volume x (Actual Mix - Budget Mix)
```

Note the weights. Volume is valued at budget price and budget mix, price at budget volume and actual mix, and the mix shift at budget price and budget volume. The skill says qualified financial professionals should review analyses before they are used in reporting.